**Q: Our security team wants to see when somebody hooked an outside identity provider up to our Claude Platform organization. Which compliance activity shows that?**

Look for `platform_federation_issuer_created` in the feed returned by the Claude API's `GET /v1/compliance/activities`. Its object is `PlatformFederationIssuerCreated`, and it records that an OIDC federation issuer was created. Creating an issuer registers an external identity provider, which federation rules can then trust when authenticating workloads.

Three fields describe the registration. `federation_issuer_id` is the new issuer's tagged ID, in the form "fdis_...". `issuer_url` gives the URL of the external OIDC identity provider that was registered. `jwks_source` tells you how the issuer's token-signing keys are obtained. To fetch only these activities, filter by type:

```
GET /v1/compliance/activities?activity_types[]=platform_federation_issuer_created
```